**Do I have to hand our CI role `AnthropicFullAccess` just so it can spin up workspaces on Claude Platform on AWS? It shouldn't be able to call models.**

That would be far more than the job requires, since `AnthropicFullAccess` grants `aws-external-anthropic:*`, inference included. A custom provisioning policy is enough. Allow these five IAM actions, each with the `aws-external-anthropic:` prefix:

- `CreateWorkspace`
- `GetWorkspace`
- `ListWorkspaces`
- `UpdateWorkspace`
- `ArchiveWorkspace`

With that set, a CI/CD role can create and manage workspaces, and the policy gives it no inference permissions, because neither `CreateInference` nor `CreateBatchInference` appears in it. Use `Resource: "*"` for the statement: `CreateWorkspace` and `ListWorkspaces` are account-scoped, and a workspace ARN has no effect on them.